Suppose other Claude Code plugins rely on yours and declare which versions of it they accept, using a semver range in their `plugin.json`. Those ranges resolve against tags in git, so your releases need to be tagged for the dependents' ranges to have something to match. Whenever a dependent plugin declares such a range on your plugin, make a git tag part of each release, which `claude plugin tag` creates for you.